**Read-only access to a GitHub Enterprise repo in a Claude Tag Bundle: possible?**

No. A Claude Tag Bundle's read-only list, `read_only_repositories`, accepts a single entry form: `owner/repo`, which names one repository on github.com. A GitHub Enterprise entry carries a host prefix, as in `host/owner/repo`, and only the write access list, `repositories`, takes that form.

Wildcards have the same limit. Both `owner/*` and `host/owner/*` are accepted by the write access list alone, so read-only access to several github.com repositories means listing each of them by name, such as `acme/handbook` and `acme/design`. The plain `owner/repo` form is the only one that works in both lists. These rules belong to the Claude Tag API, a beta available to Claude Enterprise organizations only.